# Comparing Scopes in the Linear GraphQL API: User, Team, Project, Workspace

Reads in Linear's GraphQL API operate at different levels. The entry points below come from the linear-api skill reference in Anthropic's claude-tag-plugins repository.

| Level | Entry points |
|---|---|
| Authenticated user | `viewer`, `userSettings` |
| Team | `teams(filter, first)`, `team(id)` |
| Project | `projects(filter, first)`, `project(id)` |
| Across projects | `initiatives(filter)`, `initiative(id)` |
| Workspace | `organization`, `users(filter, first, includeDisabled)` |

At the user level, `viewer` returns the authenticated user with fields such as `displayName`, `email`, `admin`, `isMe`, `teams`, `assignedIssues` and `createdIssues`. Preferences and notification settings sit in `userSettings`. The workspace as a whole is `organization`, which includes `urlKey`, `subscription`, `userCount`, `createdIssueCount`, `templates` and `integrations`, while `users` lists its members.

Team lookups accept a key as well as a UUID, as in `team(id: "ENG")`, and `teamCreate`, `teamUpdate` and `teamDelete` manage teams.

Projects are created with `projectCreate(input: {name, teamIds, description, statusId, leadId, memberIds, startDate, targetDate})` and edited with `projectUpdate(id, input)`. The `ProjectFilter` narrows lists by `status`, `health`, `lead`, `members`, `accessibleTeams` and date fields. Initiatives group work across projects.

Labels exist at two levels. `issueLabels(filter, first)` returns workspace labels unless a `team` filter makes the result team-scoped. When calling `issueLabelCreate(input: {name, color, teamId, parentId, description})`, a null `teamId` yields a workspace label, and `parentId` serves label groups.

Documents are project or team docs with Markdown `content`. They are read with `documents(filter, first)` or `document(id)`, and `documentCreate(input: {title, content, projectId | issueId})` takes a project or an issue.